Where a session runs determines what the Compliance API calls it. One that runs in the cloud is a remote session, and one that runs on the user's own machine is a local session. These names show up in error guidance too: among the transient 502, 503, 504 and 529 errors, the case of local sessions being temporarily unavailable is an exception to the usual retry rule, and it concerns sessions of the on-machine kind.